The host's `availableModels` setting doesn't decide which models session commands may reach through nested `claude -p` calls on a Claude Code self-hosted runner. The runner instead compares every call's model with a list the operator provides, where IDs are separated by commas and a trailing `*` means a prefix match. That list is `--nested-model-allow`, which can be passed more than once, or `SELF_HOSTED_RUNNER_NESTED_MODEL_ALLOW`. You must supply it whenever `--nested-model-access` (v2.1.327 or newer) is on. Both belong to the self-hosted environments public beta for Team and Enterprise plans.